Five skills and one connection make up a Claude marketplace plugin for Etsy sellers. Fee calculation is handled by `calculate-etsy-fees`, statements by `explain-etsy-bill`, shipping-inclusive prices by `free-shipping-price`, the Offsite Ads fee by `offsite-ads-check`, and profit goals by `price-for-target-profit`. The connection goes to `mcp.makebox.ai` through an included component called Makebox. Together these form the plugin named Product Pricing for Etsy.